**Worked example: finishing AI Fluency for Builders before a team meeting**

Priya, a product builder, has worked through AI Fluency for Builders on Claude Academy and has reached the course quiz that closes it. Her team lead would like to see that she finished the course. She has ten minutes before a meeting and three questions to settle.

*Does the quiz fit in ten minutes?* Claude Academy lists the quiz at 6 minutes, and it has 8 questions. Going by the listed time, it fits with four minutes to spare.

*How many questions can she miss?* The pass mark is 80% or higher. Eighty percent of 8 questions is 6.4. Assuming for the sake of the calculation that every question counts equally and earns no partial credit, 6 correct answers give 75%, which falls short, and 7 correct answers give 87.5%, which passes. Under that assumption Priya can miss one question.

*What can she show her team lead?* A passing score causes a completion badge for AI Fluency for Builders to be added to her account. From her account she can view the badge and share a verifiable link to it.

Priya takes the quiz, scores above 80%, finds the badge in her account, and sends the verifiable link to her team lead.